`config preflight` is the `openshell-gateway` subcommand run against a config before starting NVIDIA OpenShell's gateway. According to ISSUES.md in the openshell-policy reference implementation of Anthropic's claude-quickstarts repository, on OpenShell 0.1.2 it exited 0 for a config that could not start:

```
openshell-gateway --config … config preflight
```

The config was a v2 gateway config with `compute_driver = "docker"`, TLS turned on through `OPENSHELL_TLS_CERT`/`_KEY`/`_CLIENT_CA`, and `gateway_jwt`, but with no `guest_tls_*` keys. Once the gateway was actually started, startup failed and its container restarted in a loop.